**Design Review Notes: Connecting Claude to a Database with Tool Use**

*Proposal under review:* an assistant in which Claude answers questions using records from a company database. The draft states, "Claude will query the database and then respond to the user."

**Comment 1: The feature choice is sound.** Tool use, in which Claude requests outside data and the application supplies it, is built for external system integration. It links Claude to databases, APIs and other services, so a database-backed assistant is a direct match.

**Comment 2: The draft assigns the query to the wrong party.** Under tool use, Claude does not run the code that fetches data. Data retrieval is the job of the developer's server, which executes code against the external API or database. Please reword the sentence to read, "Claude will request the data, our server will query the database, and Claude will respond using the results." The plan also needs a server-side component that performs this lookup.

**Comment 3: Rely on Claude's request to drive the lookup.** One benefit of tool use is structured interaction: Claude knows exactly what information it requires and how to ask for it. The server's retrieval code should act on the specifics Claude provides, so the design should show that request as the input to the database step.

**Comment 4: Add the return trip.** The draft ends at the query. The retrieved records have to be sent back to Claude, which then writes the full answer from the user's original question and those records.

*Status:* revise the retrieval ownership and the return step, then resubmit.